**Workspace Members in the Claude API**

The organization endpoints of the Claude API include a resource called Workspace Members, which deals with the Users who belong to a given Workspace. It has five operations: List, Create, Get, Update and Delete Workspace Member. Every one of them sits under the same base path:

```
/v1/organizations/workspaces/{workspace_id}/members
```

Reading this path from left to right shows how the resource is nested. It begins with `organizations`, narrows to `workspaces`, picks out one Workspace through the `{workspace_id}` placeholder, and ends at `members`. A caller therefore supplies a Workspace ID for all five operations.

Two operations use the base path exactly as written, and only the HTTP method tells them apart. A GET request to it is List Workspace Members, and a POST request to it is Create Workspace Member:

```
GET  /v1/organizations/workspaces/{workspace_id}/members
POST /v1/organizations/workspaces/{workspace_id}/members
```

Retrieving a single member takes a longer path. Get Workspace Member appends a `{user_id}` segment to the base path and uses the GET method:

```
GET /v1/organizations/workspaces/{workspace_id}/members/{user_id}
```

List and Get thus share a method and differ in their path, while List and Create share a path and differ in their method. A GET request that stops at `members` is the List operation. Adding a User ID after `members` turns that same GET request into the Get operation for one member.